Pursuing inherently valuable analyses earlier in a deal, more comprehensively and at an economical cost, was the capability that resonated with senior dealmakers across finance and consulting. That claim comes from Anthropic's customer case study on Crunched, an AI Excel analyst that, with Claude Opus 4.5, enabled useful work which had previously been too costly to do.